**Bitmovin connector, Player tools: full list?**

The Bitmovin connector for Claude lists six tools for Player, the part of the Bitmovin platform used to stream video:

```
player_describe_player_config
player_validate_player_config
player_render_stream
player_get_license
player_list_licenses
player_list_license_domains
```

Two of the names concern player configuration (describe and validate), one concerns rendering a stream, and three concern licenses (get a license, list licenses and list license domains). Every name starts with `player_` and separates its words with underscores.